Panorama is a small education company in North America that builds Claude-powered AI tools for K-12 educators. Anthropic's customer case study lists its product as the Claude Platform and its partner as AWS, since Panorama runs Claude in Amazon Bedrock. The tools turn fragmented student data into actionable insights while maintaining strict privacy standards for sensitive educational information.